**Flagged messages sent with a user profile (Claude Platform)**

Some credentials can't read messages that were sent with a user profile. On Claude Platform, that's one possible explanation when certain requests to read flagged messages through the Safety Cases API keep returning 404. A mismatch between the message and a header on the read is another, and the header to check is `anthropic-user-profile-id`. These causes come in addition to others, such as a message that has expired.